**Q: I assumed the SKILL.md for config-guide held the whole @Claude configuration manual in one file. Doesn't it?**

It doesn't. In the claude-tag-troubleshoot plugin, the SKILL.md of the config-guide skill calls itself an index. It holds a brief overview and a table that maps topics to reference files, and it tells Claude to read the file relevant to what the user is asking about. Each reference file is described as short and self-contained.

There are five of them, and all sit in the same directory as SKILL.md:

- `agents-and-scopes.md`
- `identity-profiles.md`
- `connections-and-presets.md`
- `github-and-instructions.md`
- `best-practices.md`

The detailed guidance on configuring @Claude agents is found in those files.